**One function to answer every tool call**

The claims agent in the Claude Cookbook's Cost Optimization guide runs its tools in the client's own Python code and routes all of them through one function. Results are always strings. Structured data such as a policy record is serialized with `json.dumps`, while estimates and photo metadata come back as plain text, for example `No photos on file.` A verdict tool that ends the run simply echoes its name under `recorded` along with its arguments. The function that picks the branch by tool name is `execute_tool(name, args)`.

```python
execute_tool("route_to_supervisor", {"claim_id": "CLM-007", "reason": "Payment above authority"})
# '{"recorded": "route_to_supervisor", "claim_id": "CLM-007", "reason": "Payment above authority"}'
```